A supervisor at a cleaning service handles hours worked and pay runs in Gusto. Before connecting the account to Claude, he wants to know which actions cover those two chores.

The Gusto plugin for Claude, found in the Claude marketplace, exposes named tools, which are the individual actions available through the connection. Four of them concern payroll and time tracking:

- `list_payrolls`
- `run_payroll`
- `record_time`
- `list_time_records`

Two names pair with pay runs, `list_payrolls` and `run_payroll`, and two pair with hours, `record_time` and `list_time_records`. Each pair has one tool whose name begins with `list_` and one whose name begins with an action verb, run or record. The supervisor should keep one condition in mind: according to the plugin's listing, running payroll in Claude is available to eligible customers.